**Q: I'm new to the Zoom Video SDK. Is there a way to be told when the raw screen-share frames begin and when they end?**

There is a callback for it. `IZoomVideoSDKRawDataPipeDelegate`, the interface your class implements to receive raw frames, has `onRawDataStatusChanged(RawDataStatus status)`. The status is `RawData_On` when the share raw data stream has started and `RawData_Off` when it has stopped. The Windows screen-share guide of the Zoom plugin, in the `anthropics/knowledge-work-plugins` repository, handles both values with a switch:

```cpp
void onRawDataStatusChanged(RawDataStatus status) override {
    switch (status) {
        case RawData_On:
            // Share raw data stream started
            break;
        case RawData_Off:
            // Share raw data stream stopped
            break;
    }
}
```

The frames themselves arrive through a separate method of the same delegate, `onRawDataFrameReceived`.